Before his team adopts an installer for their shared coding environment, a platform engineer likes to read what it is made of and see how it is checked. He has just cloned Anthropic's GitHub repository anthropics/devcontainer-features, which contains Dev Container Features, including one that installs the Claude Code CLI, and he wants to know where to look first.

Two directories matter to him. The Claude Code CLI feature itself lives in `src/claude-code`, so that is the place to read the feature. The automated tests for the feature are in the `test` directory. If he wants to run tests after reading them, the repository's README gives a command for the dev container CLI:

```bash
devcontainer features test -f claude-code .
```